A sales trainer has run slide presentations about a new AI assistant, and the skeptical reps still won't open it. She is looking for a format that gets them to try it on real work.

Cyera used open, live working sessions. According to Joe Tustin, the company's Principal Technologist for Applied AI, speaking in a Q&A on claude.com, Cyera hosted 18 hours of livestreaming. Employees could come in whenever they wanted, and the hosts sat there and worked through problems with them. People worked with Claude live.

Tustin raised the livestreams while describing employees who saw Claude as a new tool they didn't trust. He said the sessions led to an aha moment, and he paraphrased the reaction this way: "oh wow, I'm now prepped for my next call, and this is a big call."